API tracing is the form of OpenTelemetry support on Claude Platform that is set up by adding a destination. There are two ways to add that destination: programmatically through the Admin API, which is the API for organization management, or in the Console. Setup also includes workspace selection, where the workspaces for the destination are chosen.